AWS SSO and similar interactive authentication methods are not supported in Claude Code cloud sessions. SSO requires a browser-based login, and that login can't run in a cloud session. Interactive auth that you rely on locally therefore doesn't carry over. For services that accept an API key or token, an Anthropic-hosted environment offers network secrets, where the agent proxy attaches the key to requests for the hosts you list.